**Sensitive desktop extension settings in the Claude Desktop migration**

Desktop extension settings marked sensitive, such as API keys, are not carried over when Claude Desktop migrates from a cloud provider to Claude Enterprise. If the user had typed a value into one, Claude installs the extension, leaves it off, and notifies the user. The user then types the value again in **Settings > Desktop app > Extensions** and turns the extension on. The on/off switches for an extension's individual tools don't migrate either, and users set them again after the migration.